A developer runs a travel-planning chatbot on the Claude API with prompt caching switched on. Conversations work fine, yet `usage.cache_read_input_tokens` stays at zero turn after turn, and nothing in the code looks wrong.

Prompt caching is a prefix match on exact bytes, so something early in the prompt is probably changing unnoticed. The way to locate it is a payload diff. Log the full JSON body of several consecutive requests, then compare each one with its neighbor.

Some difference is normal: the later request ends with a newly appended turn. Everything before that must overlap exactly, meaning the earlier request's prompt reappears byte-identical at the start of the next one. After removing `cache_control` markers, look for the first place inside that overlap where the two bodies differ. That spot is where the cache was invalidated.